**My manager wants a justification before we pay extra for the 1-hour prompt cache on the Claude API. What arguments hold up?**

Three do. The first is reuse frequency: the prompt is likely sent less often than every 5 minutes but more often than every hour, so the default 5-minute entry would expire between uses. The second is latency: response speed matters and follow-up prompts might arrive after more than 5 minutes. The third is rate limit utilization, because cache hits are not deducted against your rate limit.

If one of those describes your traffic, request the longer lifetime with `ttl`:

```json
"cache_control": {
  "type": "ephemeral",
  "ttl": "1h"
}
```

The 1-hour duration is offered on every platform that supports prompt caching.